Mandate, evidence, precedent, proof, substance, ripples and diff are the first seven of eight gates that a task goes through, in that order, under one plugin in the Claude marketplace. The listing says the component that runs this sequence keeps each change to the owner's standard. It is called `scapegoat`, and it shares its name with the Scapegoat plugin that includes it.